An IT administrator at a small animation studio gets a request from a pipeline engineer. The engineer connects to the studio's Mac through an SSH session in Claude Desktop, and commands that contact the file server beside it stop with `No route to host`.

macOS can block such a session from the Mac's local network, and the administrator is the person who can lift the block. The procedure has two parts: add the network to the Mac's allowed local networks, as Apple describes in technote TN3179 on local network privacy, then restart the Mac.

Two conditions deserve a check beforehand. The setting requires macOS 15.5 or later. Its effect is also wider than the Claude Desktop session, since every program on that Mac can then reach the network.